Connectors and skills are two separate capabilities in Claude Cowork, the product on paid Claude plans where users delegate multi-step tasks to Claude. A connector links one of the user's apps or services, such as Slack or Google Workspace, so that Claude can retrieve data from it and take actions within it. A skill is an instruction set that Claude loads dynamically to improve its performance on a specialized task. Connectors supply reach into outside tools, and skills supply task-specific instructions.